**Q: I added a tool inline with its whole definition. To take it away, do I repeat that definition? And is removal permanent?**

No on both counts. Under the Claude Messages API's `inline-tools-2026-09-15` beta, a `tool_addition` block may carry a definition, but `tool_removal`, the block that withdraws a tool, accepts only a reference. Append a system message like this:

```json
{
  "role": "system",
  "content": [{
    "type": "tool_removal",
    "tool": { "type": "tool_reference", "name": "db_query" }
  }]
}
```

The withdrawal applies from that point in the conversation onward. Should you need the tool again, a later `role: "system"` message with a `tool_addition` block can define it again or re-offer it.